The security best practices for MCP Tunnels (private beta) cover the network, monitoring, updates and stored credentials. Set `allowed_ips` to the smallest CIDR ranges that cover the MCP servers. Give the MCP Gateway and cloudflared only the network access they require, and have MCP servers expose only necessary functionality. Alert on log warnings, errors and unusual patterns. Rotate certificates on a schedule, or immediately if compromise is suspected. Apply gateway updates promptly, pinning images by SHA256 digest. Protect `tunnel-data/` (Compose) or the credentials Secret (Helm) with appropriate file permissions, encryption at rest and secrets management.